# Questions and answers on desk_agent's prompt and tool options

`desk_agent` is the auto-claims eval behind the latency cookbook in the anthropics/claude-cookbooks repository. It supplies tasks, a system prompt, simulated tools and graders to whatever agent loop drives it.

**What tools does the model get?** `tool_specs(*, big_pages=False)` returns eight: five lookups and three recorders, in a form ready to pass as `tools`. Recorders are the tools that submit a final answer. `RECORDERS` maps a task's type to its recorder, and `is_terminal(name)` returns true for them.

**What does `no_commentary` do?** It is an argument of `system_prompt(*, no_commentary=False)`. When it is set, `NO_COMMENTARY` is appended to the system prompt.

**What does `prefetch` add?** In `first_turn(item, *, prefetch=False, big_pages=False)`, turning it on puts the claim record into the first user message, and page 1 of the estimate too when the task is a quote.

**What changes with `big_pages`?** Page sizes double:

| Content | Default | With `big_pages` |
|---|---|---|
| Estimate lines | 15 | 30 |
| Ledger rows | 10 | 20 |
| Catalogue numbers | 20 | 40 |

Three tool descriptions change as well, which is why one value must go to all three functions that accept it:

```python
tools = tool_specs(big_pages=True)
first = first_turn(item, big_pages=True)
result = call_tool(item, name, args, big_pages=True)
```

**How does a bad tool call show up?** `call_tool` returns a tool's result as a string, and on bad input that string starts with `"ERROR: "`.

**Does any of this call the Claude API?** No. The package makes no API calls and uses only the standard library. It reads `items.json` and `ledgers.json` from `data/final/`, and keeps the manual's text, the parts catalogue and the graders in `_gen/`.